**First, late, running and final: tool results in async tools on the Claude Messages API**

Async tools let an application answer a slow custom tool call right away and deliver the outcome later while Claude keeps working. The feature needs no beta header of its own and is supported by Claude Opus 4.8 and newer models. Because one call can receive several `tool_result` blocks, each result is described along two separate axes: when it is sent, and whether it ends the call.

*Timing.* The result that appears in the `user` message directly after the call is the call's **first result**. Every result sent for the same call after that is a **late result**.

*Effect on the call.* A `tool_result` block with `status: "running"` is a **running result**, and the call stays open after it. Any other `tool_result` block, such as one that has no `status` field, is a **final result**, and it ends the call.

The two axes combine as follows:

| | Running result | Final result |
| --- | --- | --- |
| First result | Makes the call an async call | Ends the call at once, as in ordinary tool use |
| Late result | A progress update | Delivers the outcome and ends the call |

Two more terms come from this table. An **async call** is a call whose first result is a running result, and it counts as **running** until its final result is in `messages`. A **progress update** is a result that is both late and running: a later `tool_result` block for the same call that again carries `status: "running"` and therefore leaves the call open.